**Daily brief quickstart: prerequisites**

The Daily brief quickstart, a scheduled Slack and GitHub briefing agent on Claude Managed Agents, has two command-line prerequisites. The first is the `ant` CLI at version 2.0 or later, which has to be signed in. The second is `jq`. Signing in can be done in either of two ways: by supplying an `ANTHROPIC_API_KEY`, or by running the login command.

```bash
ant auth login
```